**`alb.ingress.kubernetes.io/ip-address-type: ipv4`**

The annotation `alb.ingress.kubernetes.io/ip-address-type: ipv4` belongs on the Claude apps gateway Ingress on Amazon EKS, where the AWS Load Balancer Controller provisions the internal Application Load Balancer (ALB). It ensures that no public-range AAAA records are published for the ALB. That matters because Claude Code's `/login` runs a private-network check on the gateway host, which requires every resolved address to be private. An internal dual-stack ALB publishes public-range AAAA records, and the check rejects them.